A replaceable channel, in the beta Claude Tag API for Claude Enterprise organizations, is a Slack channel whose record can be replaced, which changes its `slch_` ID. It must meet two conditions. First, it was set up with no settings, for example by Claude's first use, by someone adding Claude in Slack, or by a request with no settings. Second, nobody has since stored a setting on it or attached a Claude Tag Bundle. A code channel's starting model doesn't count as stored. A reply mode that a person chose in Slack doesn't count either, even when a read returns it.